Nothing on disk changes when a game modder asks his Claude-powered helper to rename textures and patch a config file. He never wrote a definition of the arguments for those shell and file-editing abilities, so he assumed Anthropic would carry the work out.

The `bash` and `text_editor` tools on Claude Platform have schemas defined by Anthropic, but a schema only describes the shape of a call. Both are client tools, meaning they run in the developer's application. They differ in this from server tools such as `web_search` or `code_execution`, which run on Anthropic's infrastructure.

His helper needs an execution step. When a Claude API response has `stop_reason: "tool_use"`, it reads each `tool_use` block, performs the command or edit itself, and sends the outcome back in a `tool_result` block whose `tool_use_id` matches the `id` of that call.